Ingrid administers a shared development container and doesn't want Claude Code firing prompts on a timer there. Asking each engineer to cancel jobs by hand hasn't worked.

One environment variable turns off Claude Code's session scheduler entirely. She sets it in the environment where Claude Code runs:

```text
CLAUDE_CODE_DISABLE_CRON=1
```

With it set, `CronCreate`, the tool that schedules new tasks, becomes unavailable, as does the `/loop` skill that repeats a prompt. Tasks that were already scheduled stop firing.

Cleanup remains possible in one case. While the project's `.claude/scheduled_tasks.json` file holds tasks, `CronList` and `CronDelete` stay available, so an engineer can still ask Claude "what scheduled tasks do I have?" or tell it to cancel one.